`excludeRollups`, `excludeGasFees`, `excludeSpam` and `internalTransfer` are boolean filters on the TRES Finance GraphQL `subTransaction` query, listed in the tres-rollup-rules skill of the TRES Finance plugin for Claude Code.

- `excludeRollups: true` leaves out sub-transactions that are already rolled up, meaning consolidated by a rollup rule.
- `excludeGasFees: true` leaves out gas and fee sub-transactions.
- `excludeSpam: true` leaves out spam.
- `internalTransfer: true` keeps internal transfers only.